**Q: Can a RAG answer with zero false statements still get graded wrong by a Claude judge?**

Yes, and it happened in the recorded end-to-end evaluation of the Claude Cookbook guide "Retrieval augmented generation" (July 2, 2024), where Claude 3.5 Sonnet judged answers generated by Claude 3 Haiku. The judge checked whether the generated answer contained the key point of the reference, which the guide calls the Correct Answer. On one question about the advantages of prompting, the generated answer listed operational benefits such as resource efficiency and speed. The reference centered on domain adaptation: adapting a model to a new domain by putting domain-specific context in the prompt, without retraining. Claude 3.5 Sonnet acknowledged that the answer wasn't wrong in what it stated, then returned `<is_correct>false</is_correct>` because the central point was missing.